A support supervisor has nearly finished building an automated workflow by himself and fears his agents will ignore it when he announces it. Nicole Judson, Influencer Marketing Manager at Miro, addressed this in Anthropic's Q&A on Claude Cowork. Her advice was to involve the people who will actually use the workflow in the setup. She did two specific things before going live. First, she recorded a Miro talktrack, a recorded walkthrough that took her team through the project. Second, she had them test the workflow with mock content. Her explanation was that "Adoption happens when people see a tool solving a real problem from someone they trust." The supervisor could follow the same order: record a walkthrough, let agents try the Cowork workflow on sample material, and launch afterward.